To remember whose logins are whose, the developer of a real-estate showing scheduler has been cramming account numbers into labels, producing names like "Alice-usr_abc123". The labels are awkward to read and have to be split apart in code.

A vault, the Claude Managed Agents container for credentials, offers a separate place for each value. `DisplayName` holds a human-readable name, and `Metadata` holds key-value pairs of strings. In Go:

```go
vault, err := client.Beta.Vaults.New(ctx, anthropic.BetaVaultNewParams{
    DisplayName: "Alice",
    Metadata:    map[string]string{"external_user_id": "usr_abc123"},
})
if err != nil {
    panic(err)
}
```

Here the name is simply `"Alice"`, written as a plain string. The scheduler's own identifier for her is recorded under the metadata key `external_user_id`. Because `Metadata` is a `map[string]string`, both keys and values are strings.